Diego's startup moved him from a personal plan to its Team plan. Signed in on the same computer, he no longer sees the projects he made earlier in the Claude Science desktop app.

Projects created under another sign-in don't appear automatically, but they're still in that sign-in's folder. He can reach them in two ways: select **Review** on the banner at the top of the home screen, or go to **Settings** > **General** > **Account** and select **Review** next to **Access previously saved Claude Science work on this computer**. On Team and Enterprise plans, if there's no banner and the setting is grayed out, his admin controls it. The desktop app has closed (access ended December 16, 2026, or January 8, 2027 for Enterprise), and Claude Science is now in Claude.